**Q: When can I safely send `user.define_outcome`? It seemed delayed once, and another time it failed with a 400.**

The session's state explains both results. In a Claude Managed Agents session with async tools (beta, header `managed-agents-2026-04-01`), a `user.define_outcome` event that you send while the session is `running` waits until the turn ends. That was your delay. An outcome evaluation waits for the end of the turn in the same way.

The 400 comes from sending the event while the session is at `requires_action`. In that state `user.define_outcome` is rejected with a 400 error instead of waiting, so check the session's state before you send it.